**Pre-launch checklist for a TypeScript browser agent**

Use this list before running Claude against real sites through the beta browser toolset in Anthropic's TypeScript SDK. `MyBrowser` is your driver, built on Playwright and implementing `file_upload`.

**Driver**

- [ ] The Playwright browser context has a request hook. `isAllowed` is the URL test that your `urlPolicy` function also applies to `navigate`:

```typescript
await context.route("**/*", (route) =>
  isAllowed(route.request().url()) ? route.continue() : route.abort("blockedbyclient")
);
```

**Toolset options**

- [ ] If the task needs uploads, they are enabled together with a file policy and an approval callable. `makeConfirm()` is your factory for that callable, which `file_upload` can't be enabled without:

```typescript
import { BetaNodeFilePolicy } from "@anthropic-ai/sdk/helpers/beta/toolsets/node";

const browser = new MyBrowser(backend, {
  configs: { file_upload: { enabled: true } },
  confirm: makeConfirm(),
  urlPolicy,
  filePolicy: new BetaNodeFilePolicy({
    uploadRoots: ["/task/uploads"],
    downloadDir: "/task/downloads",
    exposeDownloadPaths: false
  })
});
```

**Container network (egress policy)**

- [ ] Private and link-local addresses are unreachable over both IPv4 and IPv6, `169.254.169.254` (cloud metadata) among them.
- [ ] Only the hosts this task depends on accept outbound connections.
- [ ] For IP-based rules, the allowed hostnames get resolved when the container starts.
- [ ] The container's resolver is the sole permitted DNS destination.

**Download directory**

- [ ] You created `/task/downloads` yourself, with mode `0700`.
- [ ] Its mount options are `noexec,nosuid,nodev`.
- [ ] No shell tool, file tool, or other tool that Claude can call has access to it.
- [ ] Nothing executes a downloaded file or loads it into the conversation before a person chooses to.